The owner of a small bookshop is considering a shopping assistant built on Anthropic's reference code. Her first question is whether the assistant could charge a customer's card, place an order, or issue a refund by itself.

In the reference agents of the anthropics/commerce-agents repository, nothing in either the shopping interface or the merchant interface charges or places an order. The `checkout` tool only renders the cart, through `enrich_checkout` in `shopping_agent/enrichment.py`, and the host application completes the purchase. After a purchase, care consists of reads: the agent can look things up, but there is no cancel tool and no refund tool. Her own host application therefore finishes every sale, and a customer who asks the reference agent to cancel an order meets an agent with no tool for doing so.